# Pull request: route document tasks by type in our Agent Skill

**Summary**

Our Agent Skill for .docx work keeps all of Claude's instructions in one numbered list inside `SKILL.md`. That list mixes steps for making a new document with steps for changing an existing one. This change applies the conditional workflow pattern, in which the first step identifies the kind of task and the following lines direct Claude to one branch.

**New text**

```markdown
## Document modification workflow

1. Determine the modification type:

   **Creating new content?** → Follow "Creation workflow" below
   **Editing existing content?** → Follow "Editing workflow" below

2. Creation workflow:
   - Use docx-js library
   - Build document from scratch
   - Export to .docx format

3. Editing workflow:
   - Unpack existing document
   - Modify XML directly
   - Validate after each change
   - Repack when complete
```

**Notes for reviewers**

The two branches use different techniques. Creation relies on docx-js and ends in an export. Editing starts from an unpacked copy of the user's file, works on the XML itself, checks each change and finishes by repacking. Please confirm that the quoted names in step 1 match the branch labels in steps 2 and 3.

**Deferred work**

Both branches stay inline for now, since they have three and four bullets. If either one becomes large or complicated, with many steps, we should consider moving the workflows into separate files. `SKILL.md` would then instruct Claude to open the file that suits the current task.